The Messages API, which gives direct prompting access to Claude models, runs on seven platforms. They are the Claude API, Amazon Bedrock, Amazon Bedrock (bedrock-runtime), Claude Platform on AWS, Claude Models on Google Cloud (Anthropic managed), Claude Models on Google Cloud (Google managed), and Microsoft Foundry. All models are available through it on each of the seven.